Writing an offboarding checklist for a knitting-pattern generator, an engineering manager has a single line that reads "remove person, key dies." Some people only change projects while others leave the company, and Claude Platform treats their personal API keys differently.

Someone changing projects is removed from a workspace, the division of the organization that holds one project. Their personal key stops working in that workspace shortly after the removal, so the checklist shouldn't assume an instant cutoff.

Someone leaving is removed from the organization, and their personal keys are archived. Archived keys are not restored. If that person is re-invited later, they need to create new keys.

The checklist therefore needs two lines: one for workspace removal, which ends the key's use in that workspace shortly afterward, and one for organization removal, which retires the key for good.